**Two ways to point Claude Desktop at identity-provider endpoints**

Claude Desktop on 3P can locate the sign-in endpoints for a gateway's identity provider through OIDC discovery or through explicit URLs. Without discovery, supply both HTTPS endpoints, as `authorizationUrl` and `tokenUrl` in `inferenceGatewayOidc`. These two apply when no issuer is configured. With discovery, take the discovery URL, drop `/.well-known/openid-configuration`, add a trailing slash if the document's own `issuer` value has one, and enter the result as `issuer`. The parent key is deprecated but functional.

```json
"inferenceGatewayOidc": {
  "clientId": "<client-id>",
  "authorizationUrl": "<https-authorization-endpoint>",
  "tokenUrl": "<https-token-endpoint>"
}
```